The `{rate_limit_id}` segment of `POST /v1/organizations/workspaces/{workspace_id}/rate_limits/{rate_limit_id}` selects the rate limit group to change in Claude Platform's Rate Limits API. Fill it with the top-level `id` of that group's entry from the organization endpoint's response, or with the `rate_limit_id` field of the entry in the workspace list. The entry's `group` object holds another `id` beginning with `rlg_`, and that one is the wrong value. These IDs differ among organizations, so look them up in each one you manage. This write endpoint isn't offered on Claude Platform on AWS.